**Mentioning a script in Skill instructions: is the filename enough?**

Not on its own. The instructions in an Agent Skill should say plainly whether Claude is meant to execute a bundled script or to read it. The wording differs:

- **Run it**, the most common case: "Run `analyze_form.py` to extract fields"
- **Read it as reference**, for complex logic: "See `analyze_form.py` for the field extraction algorithm"

Both sentences name the same file, yet they ask Claude for different actions, which is why the verb matters. For most utility scripts, choose execution, since it's more reliable and efficient. Keep the read-as-reference wording for cases where Claude needs to look at complex logic, such as the algorithm inside the script.